A Claude Messages API 400 saying "Invalid `signature` in `thinking` block. The block is bound to a different conversation" means that a replayed block failed the preserved-thinking check. The text suggests removing the block or choosing `"drop_block"`, and usually closes by pointing to the first changed path, such as `messages.2`; that closing sentence differs by edit and may be missing. This is `error` mode, requested with the beta header `thinking-binding-controls-2026-08-01` and this setting:

```json
{"thinking": {"type": "adaptive", "block_binding": {"prefix_mismatch_behavior": "error"}}}
```